**`ant__`: a prefix to clear out of `tools`**

`ant__` is a reserved prefix for tool names in Claude Managed Agents (beta), and it matters when you turn on dynamic workflows. If the agent has a custom tool whose name starts with it, updates fail with a 400 error until `tools` is sent without that name. Renaming or removing the tool can happen in the very update that enables workflows. Session creation checks too: a new session gets a 400 error when its agent, or any agent in `workflows.predefined_agents` or `subagents.predefined_agents`, has such a tool. The `multiagent_20261001` type involved isn't available on Amazon Bedrock.